# How to turn a web page into a file with Claude Code: screenshot, GIF, or CSV

With the Claude in Chrome extension connected, Claude Code can save what happens in your browser as a file. You need extension version 1.0.36 or later, a direct Anthropic plan (Pro, Max, Ultra, Team, or Enterprise), and a `/login` sign-in. API-key authentication, `claude setup-token` tokens, third-party providers, and WSL aren't supported.

**1. Connect the browser.**

```bash
claude --chrome
```

**2. To keep a still image, ask for it to be saved.**

```text
Take a screenshot of the checkout page and save it to disk
```

Claude writes the image to disk and tells you the file path.

**3. To show a sequence of steps, ask for a recording.**

```text
Record a GIF showing how to complete the checkout flow, from adding
an item to the cart through to the confirmation page.
```

The interaction sequence is recorded and saved as a GIF file that you can share as a demo.

**4. Watch the GIF before you send it.** Claude uses your browser's login state, and a recording of logged-in pages can include account details. Review it before it goes to anyone outside your team.

**5. To keep the data on a page, name the fields and the format.** Ask for the name, price, and availability of every item on a product listings page, saved as a CSV file. Claude goes to the page, reads its content, and compiles those values into structured form.

Choose by what the recipient needs: a screenshot shows one state of a page, a GIF shows an interaction from start to finish, and a CSV holds values that were displayed on the page.